# Briefing: Concurrent changes and credentials in the Claude API Workspaces endpoints

The beta organization endpoints of the Claude API manage Workspaces under `/v1/organizations/workspaces`. Code that calls them needs to handle a conflict error and, for service account calls, a specific credential rule.

## The conflict error

The error code `workspace_changed_concurrently` comes with HTTP status 409. It means that another request changed the Workspace, so this request left the setting named in `field` as it is. The error's `details` object has the type `BetaWorkspaceChangedConcurrentlyErrorDetails`, which contains `error_code` and `field`. The listed value for `field` is `"inference_data_privacy.human_review"`, and other values may be returned.

A 409 does not tell the caller that nothing was applied. The error's `message` says which of the request's other changes are in place. The caller should read the Workspace and send the request again if the change is still wanted.

## The credential rule

Service accounts are managed as workspace members through their own collection:

```
GET  /v1/organizations/workspaces/{workspace_id}/service_accounts
POST /v1/organizations/workspaces/{workspace_id}/service_accounts
```

The `GET` call is List Service Account Workspace Members, and the `POST` call is Create Service Account Workspace Member. Both need an OAuth access token with the `org:admin` scope, and neither accepts an Admin API key.

That token has two possible origins. One is the command `ant auth login --scope org:admin`, and the other is a workload identity federation (WIF) rule. The same requirement covers all five Service Account Workspace Member endpoints: list, create, get, update and delete.